An interior designer turns down a sofa that her sourcing agent tried to add to a client's order, because the fabric is wrong for a home with cats. The app records only "no", and she would like her reasoning to reach the agent.

The `user.tool_confirmation` event in Claude Managed Agents (beta, TypeScript SDK), which answers a tool call awaiting approval, has an optional field for this, `deny_message`:

```ts
await client.beta.sessions.events.send(session.id, {
  events: [{
    type: 'user.tool_confirmation',
    tool_use_id: event.id,
    result: 'deny',
    deny_message: 'The client has cats. Choose a scratch-resistant fabric.',
  }],
})
```

The text is surfaced back to the agent, which tells the model why the call was rejected. The field goes only with `result: 'deny'`, so the app must leave it out when she approves. A denial without it is also valid. In both cases `tool_use_id` is the asking event's `event.id`.